An engineering manager at a software startup is skeptical of security tools built around generic assumptions. He wants protection that reflects his team's actual code, the instructions his developers give to AI, and the laptops they work on. Cyera's Claude Marketplace listing speaks to this concern in its description of Cyera Agent Guardian, Cyera's control layer for Claude environments. Agent Guardian runs against an organization's own repositories, prompts, and workstations. Cyera gives the reason: this way, protection is grounded in that organization's own data and access. For the manager, those three targets line up with his list, since repositories hold the code, prompts are the instructions, and workstations are the machines. The grounding in his company's data and access is Cyera's claim about how the product works.